The `budget` argument of the Python SDK's deployment update method puts a spending cap on a scheduled deployment that is already set up in Claude Managed Agents (beta). It takes a `type` of `"limit"` and a `max_list_cost` with an `amount` and a `currency`. The amount is a string in cents, so `"2000"` means $20 for each run. The returned object exposes the stored value.

```python
updated_deployment = client.beta.deployments.update(
    deployment.id,
    budget={
        "type": "limit",
        "max_list_cost": {"amount": "2000", "currency": "USD"},
    },
)
print(updated_deployment.budget.max_list_cost.amount)  # 2000
```